The EU AI Act's Article 50(2) Code of Practice on Transparency of AI-Generated Content is a set of commitments that Anthropic has signed, both as a provider of generative AI models and as a provider of generative AI systems. In practice, these commitments mean that Anthropic includes machine-readable marks in content that Claude generates. The marks serve two ends: they support transparency by signaling where content comes from, and they help Anthropic comply with its legal obligations.